# Hooks and permission decisions in Claude Code 2.1.89

Hooks in Claude Code run when a named event occurs, and what they return can influence the session. Version 2.1.89 extended the hook system in three ways.

The first extension concerns the moment before a tool runs. `PreToolUse` hooks gained a permission decision named `"defer"`. It serves headless sessions, which can pause at a tool call and later continue with `-p --resume`. On resumption the hook re-evaluates the call.

The second extension concerns the moment after a refusal. In auto mode, a classifier can deny a command. The new `PermissionDenied` hook fires after such a denial. A hook that returns the following value tells the model that it can retry:

```
{retry: true}
```

The release gave people a matching path. A command denied in auto mode now produces a notification and is listed in the Recent tab of `/permissions`, where pressing `r` retries it.

The third extension governs how much a hook can put into the conversation. Hook output longer than 10,000 characters is no longer injected directly into context. Claude Code saves it to disk and supplies a file path together with a 2,000-character preview.

The two permission features act at different points: `"defer"` holds a call open in a headless session, while `PermissionDenied` responds once the auto mode classifier has already refused.